To read the issuer, subject, audience and lifetime of an Idira Secure Workload Access JWT-SVID without sending it anywhere, decode the token file on the workload's host or in its container. This applies when spiffe-helper writes the JWT-SVID, the identity token used for Workload Identity Federation with the Claude API, to the path in `ANTHROPIC_IDENTITY_TOKEN_FILE`. The tool for the job is `jq`:

```bash
jq -rR 'split(".")[1] | gsub("-";"+") | gsub("_";"/") | @base64d | fromjson
 | {iss, sub, aud, lifetime: (.exp - .iat)}' "$ANTHROPIC_IDENTITY_TOKEN_FILE"
```